**Q: I'm new to this. Apart from handling incidents and pages, what else can the incident.io connector do in Claude?**

The Claude marketplace listing for the incident.io connector names three further abilities. First, you can browse your incident.io catalog. Second, you can query telemetry, and the listing specifies that it comes from connected observability tools, so the claim covers the tools you have connected. Third, you can run structured operational reviews. These sit alongside the incident-handling features in the same listing, such as declaring incidents and checking who's on call. The connector's tool list includes `ask_telemetry` and three catalog tools: `catalog_entry_list`, `catalog_entry_show` and `catalog_type_list`.